Zoom Mail plugins are apps that run inside the Zoom Mail tab of the Zoom client. They are built with the Zoom Apps SDK. The Zoom Mail reference in the partner-built Zoom plugin for Claude gives two ways to get that SDK into a project: install the npm package, or load the script from Zoom's CDN.

```bash
npm install @zoom/appssdk
```

```html
<script src="https://appssdk.zoom.us/sdk.js"></script>
```